`allowedMcpServers` and `deniedMcpServers` can appear together in one Claude Code MCP policy. The first lists what may load, and the second lists what is blocked regardless of the allowlist.

```json
{
  "allowedMcpServers": [
    { "serverUrl": "https://mcp.sentry.dev/*" },
    { "serverCommand": ["python", "/usr/local/bin/approved-server.py"] }
  ],
  "deniedMcpServers": [
    { "serverName": "dangerous-server" },
    { "serverUrl": "https://*.untrusted.example.com/*" }
  ]
}
```

When this `serverName` denylist entry is in managed settings, any server called `dangerous-server` is blocked on its name alone.